The adoption analytics agent is one of the bespoke agents that product manager Jess Yan built on Claude Managed Agents. It has persistent access to internal databases and skills for understanding the data schemas, and it runs queries to surface interesting outliers and patterns. As she describes it in "Product development in the agentic era," memory of prior runs lets the agent build on earlier findings and continuously advance its perspective.